**Q: An Anthropic API key is all I need to run the cookbook's classification evaluation, correct?**

No, two keys are required. Before running the classification evaluation in Anthropic's claude-cookbooks repository, you must define both `ANTHROPIC_API_KEY` and `VOYAGE_API_KEY` as environment variables. Open a terminal, navigate to the `evaluation` directory, and set them:

```
export ANTHROPIC_API_KEY=YOUR_API_KEY
export VOYAGE_API_KEY=YOUR_API_KEY
```

Replace each `YOUR_API_KEY` placeholder with the matching key. Then, still from the `evaluation` directory, start the run with Promptfoo, the evaluation tool the cookbook launches through npx:

```
npx promptfoo@latest eval
```